# Briefing: result metadata in the Snowflake SQL API v2

A successful response from the Snowflake SQL API v2 describes its results in an object called `resultSetMetaData`. The endpoint reference of the snowflake-api skill, part of Anthropic's claude-tag-plugins repository, shows this shape:

```json
"resultSetMetaData": {
  "numRows": 1234,
  "format": "jsonv2",
  "rowType": [
    {"name": "COL_A", "type": "fixed", "scale": 0, "precision": 38, "nullable": true, "length": null}
  ],
  "partitionInfo": [
    {"rowCount": 1000, "uncompressedSize": 524288},
    {"rowCount": 234,  "uncompressedSize": 122880}
  ]
}
```

**Format.** The value reported is always `"jsonv2"`. A request may contain `resultSetMetaData.format`, but the `/api/v2/` endpoints disregard it, so setting it serves no purpose.

**Columns.** Each `rowType[]` entry describes one column. Its `type` is `fixed` (DECIMAL/NUMBER/INT), `real` (FLOAT/DOUBLE), `text` (VARCHAR/STRING), `binary`, `boolean`, `date`, `time`, `timestamp_ltz`, `timestamp_ntz`, `timestamp_tz`, `variant`, `object`, `array`, `geography`, `geometry` or `vector`.

**Partitions.** `partitionInfo[]` has one entry for each partition, a piece of the result set. In the example, the 1000 rows of partition 0 come inline with the `200`. The other 234 rows are retrieved from `GET /api/v2/statements/{handle}` with `?partition=1`, since the parameter is 0-indexed and is omitted for partition 0.

**Cautions.** Partition responses after the first are gzip-compressed (`Content-Encoding: gzip`) and hold only `data`, without metadata, so the column descriptions have to come from the first response. Partitions are immutable and stay independently fetchable for 24 hours. The GET returns `404` for a handle that is unknown or expired.